### `--teleport` and Remote Control error wording

The Claude Code flag `--teleport`, one of the flags for moving work between your terminal and the cloud, connects through the same Remote Control session infrastructure that cloud sessions rely on. Because of that shared path, its authentication and session-expiry failures are worded in Remote Control terms. Typical messages are `Remote Control session expired` and `Access denied`. The token behind the connection has a short life and is scoped to your account.